**Seo Pop in the Claude marketplace**

Seo Pop is a plugin listed in the Claude marketplace at claude.com/marketplace/plugins/seo-pop. It deals with two related subjects: SEO, short for search engine optimization, and AI search. The listing's summary opens with the words "SEO and AI search for one site or many," so the plugin is presented both for work on a single website and for work across several of them.

The listing names nine areas that the plugin covers:

1. site audits
2. keywords
3. backlinks
4. competitors
5. rank tracking
6. content briefs
7. mentions in ChatGPT, Gemini and Perplexity
8. Business Profile
9. Maps rank grids

The AI products in that list appear together in the seventh entry, which names ChatGPT, Gemini and Perplexity and concerns mentions in them. All nine entries are the listing's own description of the plugin's scope.

Two components make up the plugin, and their names are easy to confuse. One is a connector called Seo Pop, written with capitals and a space exactly like the plugin itself, and it connects to seopop.io. The other is a skill called seo-pop, written in lowercase with a hyphen, which is also how the name appears at the end of the marketplace address. The listing shows both under the heading "What's included."